**Confluence Cloud v1 and v2: which API version handles which task**

The confluence-api skill in Anthropic's claude-tag-plugins repository includes an endpoint reference for the Confluence Cloud REST API. That API exists in two generations: v2 under `/api/v2/` and v1 under `/rest/api/`. Neither covers everything, so an integration needs to know where each job lives.

| Task | Version | Endpoint |
|---|---|---|
| Identify the authenticated user | v1 | `GET /rest/api/user/current` |
| List groups | v1 | `GET /rest/api/group` |
| List a group's members | v1 | `GET /rest/api/group/{groupId}/membersByGroupId` |
| Search users | v1 | `GET /rest/api/search/user` |
| Read a space's permission grants | v2 | `GET /api/v2/spaces/{id}/permissions` |
| Space settings | v1 | `GET/PUT /rest/api/space/{key}/settings` |
| Space theme | v1 | `GET/PUT/DELETE /rest/api/space/{key}/theme` |
| Page view/edit restrictions | v1 | `GET/PUT /rest/api/content/{id}/restriction` |

Two gaps in v2 explain much of the table. According to the reference, v2 has no user endpoints yet, so user and group lookups go to v1, and the `current` call doubles as a sanity check. Search is the second gap. CQL, the query syntax for Confluence search, lives only in v1. The user search takes it through a `cql` parameter, as in `user.fullname ~ "jane"`.

Splitting work across versions causes no trouble with identifiers in search results. A v1 search and a v2 read return the same numeric IDs, so the two can be mixed freely.

Space administration is divided between the versions. The v2 permissions call returns results shaped as `{principal:{type,id},operation:{key,targetType}}`, while settings such as `routeOverrideEnabled`, the theme and page-level restrictions are reached through v1.